**I moved my app from hosted Claude Managed Agents to our self-hosted server, and now the agent acts as if it can't see the screenshot I link in my message. What broke?**

Check how your server reaches the model. On a self-hosted Claude Managed Agents server, an image or document in a user message that has a `url` source loads when the server calls the Claude API with no model gateway. In any other setup, such as routing calls through your own gateway, the model receives just the URL and never gets the content behind it.

The fix is to send the content itself. Give the screenshot a `base64` source. For documents, you have two options: a `base64` source or a `text` source.